Edge cases and rigid workflows once took up much of the Parcha team's energy. By the team's account, those workflows solved the problem for most existing customers but "were very hard to generalize to a broader set of use cases." Engineers at the compliance company then turned their focus to tools and large language model applications that address real problems and strengthen regulatory programs. Anthropic's customer case study ties that shift to making the Claude Agent SDK a key part of Parcha's agentic engine.